**Q: I run agents as cloud workloads and want them to call MCP servers as themselves, or sometimes on behalf of a user. Which standards is MCP betting on for that?**

The Model Context Protocol (MCP) roadmap of 2026-11-16 calls this work "agent identity and delegation" and gives it to the Agent Identity Working Group, which is forming during the roadmap period. The aim is an opinionated way for agents to reach MCP servers through either their own identity or a user-delegated identity. Three pieces are in focus:

- Workload Identity Federation
- The Identity Assertion JWT Authorization Grant (ID-JAG), which Enterprise-Managed Authorization uses
- RFC 8693 token exchange

The work is to be coordinated with the IETF OAuth and WIMSE working groups. It is planned work rather than a firm commitment, so its form and timing may change.